**Briefing: the Jump connector for Claude**

Jump appears in the Claude marketplace under the tagline "Trusted AI for advisors & financial professionals". Its listing calls Jump the #1 AI platform for advisors and financial professionals, a ranking that is the listing's own claim about the product.

The Jump connector is the link that lets Claude reach information held in a user's Jump account. It covers three kinds of information: meeting data, contacts and documents. What Claude can read through it is the same data that the user already sees in Jump.

Two limits define that access. The first is that it is read-only, so nothing is created, changed or deleted. The second is that all access is scoped to the user's authenticated Jump account, meaning the account that the user has signed in to.

Within those limits, Claude can do four kinds of work with the connector:

1. It can list and search meetings by date or by keyword.
2. It can retrieve transcript snippets and AI-generated summaries.
3. It can run semantic search, which is search by meaning, across the content of meetings and documents.
4. It can look up contacts and meeting participants.

Each of these four activities finds or retrieves something that already exists in Jump. An advisor who asks Claude to find last month's meetings or to pull up a summary is asking for a read, which the connector supports. A request to edit a contact or remove a document is a change, which the connector does not make.